An accountant named Teo is halfway through month-end close when he learns that his invoicing vendor has switched the web address of its Claude integration. He starts planning to copy figures by hand, expecting to be locked out.

He can skip that plan. Teo added the integration from the Claude Connectors Directory, the catalog of MCP servers that work across Claude products. When a provider updates the endpoint URL behind its directory listing, any connector added before the change goes on using the endpoint it was installed with. His authentication with the service is unaffected as well, so he does not have to sign in again to keep working. A new sign-in is needed when he chooses to move to the new endpoint, which he does by removing the connector and re-adding it from the directory.